**`inferenceVertexProjectId`**

`inferenceVertexProjectId` is a string configuration key, available since Claude Desktop 1.2581.0. It holds the Google Cloud project ID for Vertex AI inference when Claude Desktop on 3P uses Google Cloud's Agent Platform. The key is labeled "Consent required": a value delivered by a bootstrap server applies only after the user approves it, unless machine-scoped device management set that server's address. The `trustBootstrapDelivery` key overrides that default. A value set in an MDM profile, the local configuration file or the Enterprise Admin Console needs no approval.